Sorting inbound NDAs by how much review each one needs is a task Claude can handle quickly. An agreement that needs full legal review is labeled RED, one that calls for counsel review is labeled YELLOW, and one that is likely standard is labeled GREEN. The skill that produces this classification is `/triage-nda`, and it becomes available in chats after adding the Legal plugin.